A graduate student has just sequenced thousands of cells and has no labels for any of them. A published collection of similar cells already carries expert-assigned cell types, and she wants a written guide to carrying those names over to her own data.

Anthropic's knowledge-work-plugins repository on GitHub has one. Its bio-research plugin, which works with Cowork or installs directly in Claude Code, includes a scvi-tools skill, and that skill holds the file `bio-research/skills/scvi-tools/references/label_transfer.md`, titled "Label Transfer and Reference Mapping with scANVI". The file covers using scANVI, a model available in scvi-tools as `scvi.model.SCANVI`, to transfer cell type annotations from a reference atlas to query data. In her case the annotated collection is the reference atlas and her unlabeled cells are the query.